**How to get past file-related errors in Claude Code**

Files figure in Claude Code errors in several roles: as write targets, as names on a command line, as items sent to a connector, and as attachments that a mod reads. Work out the role first, then apply the matching step.

1. **A write was blocked.** Look for the setting name in the message, as in `<path> is outside <dirs>; the permissions.blockWritesOutsideWorkingDirectories setting blocks writes outside the working directories`. With this setting on, Claude Code refuses writes beyond the session's working directories. Asking Claude to edit a Claude Code settings file does not help, because writes to those files are blocked as well while the setting is on.

2. **A command was held back over a file name.** `not run: a file here has the name of this option` comes with its own correction. Apply it and run the command again. A typical correction replaces `*` with `./*`.

3. **A file never reached a connector.** `No file was sent: an organization policy doesn't allow sending files to claude.ai connectors` and `Your organization's settings don't allow sending files to connectors` both trace back to your organization's policy on sending files to claude.ai connectors.

4. **A mod could not reach an attachment.** Mods hook into events such as `prompt.submit`. If yours triggers `no prompt.submit in flight carries an attachment under that id`, confirm two things: `$.prompt.media` is called inside a `prompt.submit` hook, and that hook's `e.attachments` lists the `id` being passed. The types for your build describe `$.prompt.media`.